**My model provider accepts a request parameter that Claude Code has no option for. Any way to slip it in?**

Use `CLAUDE_CODE_EXTRA_BODY`. Its value is a JSON object, and Claude Code merges that object into the top level of the model request bodies it sends. This is handy for provider-specific parameters that Claude Code doesn't expose directly. In this example, `your_provider_param` is a placeholder for your provider's real field name:

```bash
export CLAUDE_CODE_EXTRA_BODY='{"your_provider_param": "value"}'
claude
```

Don't count on the fields reaching every single request. Some requests made outside the conversation, `/model` checks among them, go out without the merged object.